Training data that ends in May 2026 belongs to Claude Opus 5. A user asking this model about an event from July 2026 is asking about something past its knowledge cutoff, which is the date where a model's training data stops, and the answer may not contain accurate information. An event from April 2026, by contrast, falls inside the period covered by Opus 5's training data.